**Before I book time with our cloud admin: what's the sequence for linking a cloud account to an Anthropic organization?**

Expect three stages, in this order:

1. **Identify the account.** You enter the ID of the AWS account, Google Cloud project, or Azure subscription in the Verification Portal, where organizations request Anthropic's programs.
2. **Grant verification access.** Anthropic gets read access that differs by cloud, and you can remove it later. Only someone who administers the account can run the setup in your cloud.
3. **Verify.** The portal checks the result, and you end with an account that shows as Linked.

Check for reasons to wait before starting. Contact your Anthropic account team first if the account already has zero data retention (ZDR) or a data retention exemption, or if you offer end customers ZDR.